An IT administrator at a game studio listed the studio's plugin catalog for recommendations in Claude Code's managed settings a week ago, yet no developer has seen one.

A name in `pluginSuggestionMarketplaces` takes effect only when two things are both true. First, the marketplace is registered on the machine. Second, the same managed settings declare the source it is registered from, either in the `extraKnownMarketplaces` entry for that name or in `strictKnownMarketplaces`. The declaration can be skipped only for the official marketplace.

If `acme-corp-plugins` is registered from a GitHub repository, this `managed-settings.json` declares it:

```json
{
  "pluginSuggestionMarketplaces": ["acme-corp-plugins"],
  "strictKnownMarketplaces": [
    { "source": "github", "repo": "acme-corp/approved-plugins" }
  ]
}
```

`strictKnownMarketplaces` is an allowlist that also limits which sources users can add, and it registers nothing, so the first condition still has to be met separately.